`system:` in the Anthropic PHP SDK takes an array of text blocks, and that form is how a system prompt gets cached on the Claude API. The last block carries `'cacheControl' => ['type' => 'ephemeral']`. Array-shape syntax with camelCase keys, such as `cacheControl`, is the idiomatic way to write these blocks in PHP.

```php
$message = $client->messages->create(
    model: 'claude-opus-5-6',
    maxTokens: 16000,
    system: [
        ['type' => 'text', 'text' => $longSystemPrompt, 'cacheControl' => ['type' => 'ephemeral']],
    ],
    messages: [['role' => 'user', 'content' => 'Summarize the key points']],
);
```